A developer building a homework helper for a biology course sends the same textbook chapter to Claude every time a student asks a question. Each request carries the whole file again, and the code that attaches it runs on every call.

The Files API on Claude Platform removes that repetition. It uploads a file once and returns an identifier. Later Messages API requests point to the file through `file_id` in a content block, which is one item in a message's `content` list. With the Anthropic Python SDK 0.124.0 or later:

```python
import anthropic
from pathlib import Path

client = anthropic.Anthropic()
uploaded = client.files.upload(file=Path("chapter3.pdf"))

chapter_block = {
    "type": "document",
    "source": {"type": "file", "file_id": uploaded.id},
}
```

The app stores `uploaded.id` and places this small block in each student's request, so many API calls share one upload.